**Who secures and deletes session data on members' computers**

Responsibility for protecting and removing session data kept on members' machines falls on the organization itself when a Claude Enterprise organization uses the unified HIPAA configuration. That data comes from two products that save it locally: Cowork (local mode), which runs in Claude Desktop, and Claude Code (local mode), which runs in the terminal and in the Claude Desktop Code tab.